**How to apply a one-time plug from the Reconciliation Gaps dashboard**

These steps use the HTML dashboard generated by the tres-recon-gaps skill in the TRES Finance plugin for Claude Code.

1. **Narrow the list.** Type in the text search, choose a direction (All, Positive or Negative), or pick a platform from the list, which is populated automatically. The "X items" count pill updates in real time with every filter.

2. **Find the asset.** Gaps are grouped by asset. A group header shows a purple-tinted 36×36px avatar bearing 2-letter initials from the asset symbol, along with the name, the list of platforms, the row count and the net fiat gap, which is blue or red according to its sign. Groups are open when the page loads, and a click anywhere on a header collapses or reopens it.

3. **Choose the button.** The Actions column of every row offers two. "↳ Plug", outlined in blue, is the one for a one-time plug; "⟳ Auto-fill", outlined in purple, is for a gap-fill rule.

4. **Click "↳ Plug".** The prompt goes to the clipboard, "✓ Copied" flashes on the button, and a toast notification at the bottom right says "Prompt copied — paste it in the Claude chat to resolve this gap."

5. **Paste into the Claude chat.** The copied text is a single self-contained line built on this template:

```
Please plug the reconciliation gap for wallet "<name>" (<short-address>), asset <symbol> on <platform>. Direction: <INFLOW/OUTFLOW>, amount: <amount> (<$fiat>).
```

If a modal is open at any point, pressing ESC or clicking the overlay outside it closes it.